**Worked example: reporting a text editor edit back to Claude with the Python SDK**

A user asked `claude-opus-5-6` to fix a syntax error in `primes.py`. The model viewed the file and then requested a `str_replace`, the text editor tool command that substitutes one string for another.

Before touching the file, the application does two things. It backs up `primes.py` so that a bad edit is recoverable. It also confirms that `old_str` occurs at exactly one place, which prevents edits elsewhere in the file. With both done, it writes the change and sends this request:

```python
client = anthropic.Anthropic()

response = client.messages.create(
    model="claude-opus-5-6",
    max_tokens=1024,
    tools=[{"type": "text_editor_20250728", "name": "str_replace_based_edit_tool"}],
    messages=[
        # Previous messages...
        {
            "role": "assistant",
            "content": [
                {
                    "type": "text",
                    "text": "I found the syntax error in your primes.py file. In the `get_primes` function, there is a missing colon (:) at the end of the for loop line. Let me fix that for you.",
                },
                {
                    "type": "tool_use",
                    "id": "toolu_01PqRsTuVwXyZAbCdEfGh",
                    "name": "str_replace_based_edit_tool",
                    "input": {
                        "command": "str_replace",
                        "path": "primes.py",
                        "old_str": "    for num in range(2, limit + 1)",
                        "new_str": "    for num in range(2, limit + 1):",
                    },
                },
            ],
        },
        {
            "role": "user",
            "content": [
                {
                    "type": "tool_result",
                    "tool_use_id": "toolu_01PqRsTuVwXyZAbCdEfGh",
                    "content": "Successfully replaced text at exactly one location.",
                }
            ],
        },
    ],
)
```

Three details stand out. The `tools` list appears again in this follow-up call, using `text_editor_20250728`, the type for Claude 4 and later models. The tool entry has no input schema, since this tool's schema lives in the model and cannot be modified. The `messages` list replays the history, then Claude's text and `tool_use` blocks, and ends with the user turn that holds the `tool_result`.